**Q: I've maintained NCCI pulls before. In the anthropics/healthcare fraud-detection skill, I'd guess the PTP filename needs rechecking every quarter. Is that so?**

A: Yes. The NCCI Procedure-to-Procedure (PTP) edits come as quarterly CMS zip files, split into parts f1 to f4, and the `v###` version in the name must be re-probed each quarter:

```
cms.gov/files/zip/medicare-ncci-{q}-practitioner-ptp-edits-ccipra-v###r0-f{1-4}.zip
```

They fill the tables `ptp` and `ptp_medicaid`, which feed detector D2, one of the skill's deterministic claim checks. The other NCCI dataset, Medically Unlikely Edits (MUE), is also a quarterly CMS zip. It fills `mue` and `mue_medicaid`, which feed detectors D1 and D11.